"What stops a web page from telling the assistant to do something I never asked for?" A purchasing manager at a furniture workshop raised this before letting an AI assistant act in his browser, where it would read pages written by strangers.

The risk he described is prompt injection: instructions planted in content that a model reads. Anthropic describes two safety mechanisms in Claude in Chrome, the product through which Claude acts in the browser, and they examine different things. Probes screen web content for prompt injection, which is the manager's direct concern. Separately, a safety classifier validates each browser action before it is performed.

One mechanism looks at the material coming in from the web, and the other looks at what Claude is about to do. The second matters because, since general availability, Claude can act without needing approval for each action.